The model `claude-haiku-5-5` joined ClaudeForFoundationModels (anthropics/ClaudeForFoundationModels) on 2026-10-07. It came after two related additions in September 2026: `claude-opus-5-5` on 2026-09-22 and `claude-sonnet-5-5` on 2026-09-28. Each of the three models had a release of its own, and the one that introduced `claude-haiku-5-5` carried the version number 0.2.3.